`claude plugin validate <path>` is the Claude Code command that checks a plugin marketplace. For `<path>`, it accepts the marketplace root, which is the directory containing `.claude-plugin/`, or the marketplace file itself. The file name matters: call the file `marketplace.json` so the command validates it as a marketplace and not as a plugin manifest.

```bash
claude plugin validate .claude-plugin/marketplace.json
```